**My team would love to try Claude Mythos through Bedrock. We know the IDs, so is anything else in the way?**

Verification is. The Claude Mythos models on Amazon Bedrock have limited availability: they're open only to organizations verified through Anthropic's verification programs, of which the Cyber Verification Program is one. A verified organization calls them by inference profile ID, meaning a routing prefix, a period and the base ID. Claude Mythos 5.2 has the base ID `anthropic.claude-mythos-5-2` and takes `global`, `us` or `eu`. Claude Mythos 5.1 has the base ID `anthropic.claude-mythos-5-1` and takes `global` or `us`, as in `us.anthropic.claude-mythos-5-1`.